**Deciding whether gateway pods on EKS need Secrets Manager access**

Whether a Claude apps gateway role on Amazon EKS needs permission on AWS Secrets Manager depends on who fetches the secrets. If the pods fetch them, the permission is required. The Secrets Store CSI driver's AWS provider is such a case, since it uses the mounting pod's service account for its reads. If the Kubernetes Secrets are produced by another route, the pods don't need that permission and it should be left off. In the AWS example, the managed policy that this decision keeps or drops is `claude-gateway-secrets-read`.